Looking something up in the Forge docs or the Atlassian Design System is a need that one Claude marketplace plugin meets via MCP. Its listing phrases the feature as "Forge docs and Atlassian Design System lookups via MCP". The plugin offering it is Atlassian Forge Skills, a Forge app builder skill bundle for Atlassian Forge workflows.